**Can one command list my agents and show the HTTP traffic behind it?**

*Total beginner here. I'm learning how the Claude API works underneath and figured that watching a simple listing call would teach me something. I have the `ant` CLI installed.*

Yes, this does both:

```bash
ant --debug beta:agents list
```

The `beta:agents list` part fetches your agents. Agents are a beta resource, which is why the name starts with `beta:`. The `--debug` flag adds a printout of the underlying HTTP request and response, meaning the headers and body that went out and came back. That printout is written to stderr, the stream programs use for diagnostics, and your API key appears in it only in redacted form.